Jonas, a front-end developer, has cloned Anthropic's spreadsheet sample app and wants to tweak the interface on his own machine. He is unsure which folder holds the screens and which holds the desktop plumbing or the Python scripts.

The Claude Agent SDK Excel Demo is laid out like this:

```
excel-demo/
├── agent/
│   ├── create_workout_tracker.py
│   ├── create_budget_tracker.py
│   └── README.md
├── src/
│   ├── main/
│   └── renderer/
└── package.json
```

The React UI components are in `src/renderer/`, so that is where Jonas starts. The Electron main process lives in `src/main/`. The `agent/` folder contains the Python examples and the Excel agent setup, including the workout and budget tracker scripts. The `package.json` file is at the root of `excel-demo`. His changes should stay experimental, because the Excel Demo is for local development only and not for production or use at scale.